Before a festival, a theater company's publicity volunteer has a stack of rehearsal photos and one video, and each has to be prepared and then reshaped for several social networks. Doing every file separately would take his whole weekend.

Adobe for Creativity, a plugin in the Claude marketplace, is described as covering this kind of job. According to its listing, users can edit multiple assets at once, adapt them for different platforms, and complete multi-step creative workflows for polished results. It draws on Adobe Creative Cloud tools for images, vectors, design, and video.

The listing's sample requests fit two parts of his task. For editing many files together, it suggests "Batch edit these photos — make them warm, consistent, and cinematic." For adapting to platforms, it suggests "Create social variations of this post for Instagram, LinkedIn, and TikTok."